**Getting plan mode back when Claude Code shows a plan sidebar**

Claude Code's plan sidebar (v2.1.346 or later) keeps your current permission mode, so Claude may edit while planning. To have `/plan` and `Shift+Tab` enter plan mode again in every session, turn the sidebar off. Do this from a session that has the sidebar: open `/plugin`, go to the **Built-in** tab, find the mod called `cc-plugin-plan`, and disable it. If you need plan mode for just one session, leave the mod alone and launch with the flag:

```bash
claude --permission-mode plan
```